**Q: Claude app too slow, bill too high. Rewrite the prompt?**

Consider your model choice before you invest in a rewrite. Latency and cost in a Claude application can sometimes be improved more easily by choosing a different model than by prompt engineering. The word "sometimes" matters here, because a model switch is an option to evaluate and is not a guaranteed fix. Prompt engineering is suited to success criteria that the prompt can control, and some criteria are better met by other means. If you try another model, run your empirical tests against your success criteria to see whether the results still meet them.